**Q: If I tell the ip-legal plugin that I only do trademark work, I skip the patent and open source questions, correct?**

Correct, and the copyright questions too. In the ip-legal plugin from Anthropic's claude-for-legal repository, picking only trademark during the cold-start interview skips the patent, copyright and OSS (open source) interviews entirely. The IP areas you select also determine which of the plugin's skills are enabled:

- Trademark: `/clearance` and `/cd`
- Patent: `/fto` and `/infringe`
- Copyright: `/takedown`
- Open source: `/oss`

So a trademark-only answer corresponds to `/clearance` and `/cd`, while someone who selects patent and open source gets `/fto`, `/infringe` and `/oss`.